Claude Code 2.1.327 added waits before some work begins. The first subagent on a given model now waits up to 1.5 seconds for that model's settings from Anthropic, or up to 10 seconds in `claude -p`, the non-interactive mode, instead of starting without them. Restarted background subagents, and turns that start by themselves, were also changed to wait for plugins to load.